To find out which layout Claude is showing on the web or in Claude Desktop, click your initials or name in the lower left corner and read the account menu. An entry reading "Back to the old look" confirms that the new look (beta, gradual rollout on Free, Pro, Max and Ultra) is active. Enabling it is possible only when the menu offers "Try the new look," and without that entry no setting exists to switch on.